**Running a coaching practice from Claude**

A coach who keeps a practice in the Fysigo app and wants to run it from Claude can do so through a connector that reaches app.fysigo.com. That connector, the Fysigo MCP connector, comes with a plugin in the Claude marketplace named Fysigo. One condition applies to anyone who adds it: the plugin is for adults only, meaning users aged 18 and over.